**Q: Our batch of design variants stopped partway and we ran it again. Now some rows in the claude-for-manufacturing variant manifest say `reused_existing`, which I hadn't seen in older manifests. What does it mean?**

That status marks a variant that was measured rather than created again. It means that a variant document with the same name and the same parameter values already existed, left from a partial batch or a re-run.

The value is new in version 4 of the variant manifest contract in Anthropic's claude-for-manufacturing plugin, which defines what `design-space-explore` emits for `trade-study-report`. It joined the row statuses `generated`, `regeneration_failed`, `skipped` and `hand_authored`. Because `reused_existing` is a status other than `generated`, the row's `status_detail` field is required as well.